An engineer on a travel-booking chatbot has several sets of Anthropic settings on her laptop and cannot tell which one her test script is using today.

Those sets are profiles, the named configuration files read by the Anthropic SDK and the `ant` CLI. The name of the active profile resolves in three steps:

1. `$ANTHROPIC_PROFILE`.
2. The contents of `<config_dir>/active_config`, a one-line file in the configuration directory.
3. The literal name `default`.

She checks the variable first, then the file. Two commands write `active_config`. `ant profile activate <name>` does, and so does `ant auth login` when it names a profile or when the file does not exist yet. An earlier sign-in may therefore explain the name she finds. To switch to her staging profile, she makes sure that `ANTHROPIC_PROFILE` is unset and runs:

```bash
ant profile activate staging
```